On Amazon Bedrock, which is a different listing from Amazon Bedrock (bedrock-runtime), the Messages API can turn off thinking for seven Claude models. Four are Claude Opus 4.8, Claude Opus 4.7, Claude Sonnet 5 and Claude Haiku 4.5. The remaining three work only at `high` effort or lower: Claude Opus 5 and Claude Haiku 5.5 take `disabled` as `thinking.type`, and Claude Sonnet 5.5 takes `between_tools`. With thinking off, the model begins its answer or first tool call right away.